The four scopes of signing in with Claude (beta) are `openid`, `email`, `profile` and `offline_access`, and apps of both client types can request them. `openid` yields an ID token that identifies the person who signed in. `email` places the person's email address in that token, and `profile` places the person's name in it. Neither `email` nor `profile` works without `openid`.